Hana sells hand-poured candles on Etsy and is tempted to take 20% off the whole shop. She knows her wax, jar and wick costs, but she cannot tell whether the smaller candles would still earn anything once Etsy's fees come out.

Sale & Profit Check for Etsy, a plugin listed in the Claude marketplace, is made for this check ahead of a sale. Hana enters the discount she has in mind and sees three things: what each listing earns after Etsy fees and her own costs, which listings would lose money, and how far the discount can go. Because both the fees and her costs are subtracted, the figure per listing is profit and not just the discounted price. She gets the plugin through the "Add to Claude" button on its marketplace page.